**The `design-system` folder in a plugin**

`design-system` is the exact folder name that a plugin must use to carry a design system (brand files for designs and slides) in Claude Desktop on third-party (3P). An admin shares design systems with the organization through a plugin marketplace, such as a Git repository, with one plugin for each design system.

```text
acme/brands
  .claude-plugin/
    marketplace.json
  acme-design-system/
    .claude-plugin/
      plugin.json
    design-system/
      README.md
      tokens.json
      tokens.css
      fonts/  assets/
```

Here `acme/brands` is the repository and `acme-design-system/` is one plugin. A plugin must always include `tokens.css`.